Opus 5.5 and 5.6 pricing sits below that of Claude Opus 5, 4.8, 4.7, 4.6 and 4.5 on every rate. The figures are in USD per million tokens.

| Rate | Claude Opus 5.6 and 5.5 | Claude Opus 5, 4.8, 4.7, 4.6, 4.5 |
| :-- | :-- | :-- |
| Base input | $4 | $5 |
| Output | $20 | $25 |
| 5-minute cache writes | $5 | $6.25 |
| 1-hour cache writes | $8 | $10 |
| Cache hits and refreshes | $0.20 | $0.50 |